**Where do I put a rule like "deny files labeled Confidential" in Claude Enterprise?**

*New here. I found the label field in the Compliance API and figured there'd be a matching setting.*

The place for that rule is label checks in Inference hooks, which is what you use to allow or deny uploads by Microsoft Purview sensitivity label.

The field you found has a different job. `purview_sensitivity_labels` in the Compliance API reports the labels that a file had at upload, and it can appear in file metadata, chat messages, and the Activity Feed's upload activities. That reporting is in beta for Claude Enterprise organizations. Read it when you want to know how uploaded files were labeled, and use Inference hooks label checks when you want the label to decide whether an upload is allowed.